**How does grow-pipeline decide what format my results come in? I've seen other tools dump everything into a .md file.**

It follows your stored preference and never defaults to a markdown file. The grow-pipeline skill in Anthropic's small-business plugin has Claude check the `Output preference` setting in the `## Business context` block, a rule that comes from the plugin's shared style guide at `../../shared/artifact-style.md`. If your preference is "best for skill", grow-pipeline uses the visual artifact, an HTML page, because its output is a list you work from rather than prose. Markdown is delivered when md is the preference you stored.